In the transcript of a Claude session that ran on a user's machine, you can see what was searched for or what code was submitted, because the tool call keeps the query or code in its `input`. The web search results or code execution output, being non-text items in the tool result, are withheld. The Compliance API's local session messages endpoint for Claude Enterprise organizations sets `truncated` to `true` on that tool result block and puts a single `[N non-text item(s) not shown]` entry in their place.